**Retiring credentials in Claude Managed Agents: archive or delete**

In Claude Managed Agents (beta), a vault is the collection of third-party credentials associated with one end user. There are two ways to take a vault or a single credential out of service, and they differ in what they leave behind.

Choose **archive** when you want the secrets gone but the history kept. Sending `POST /v1/vaults/{id}/archive` archives the vault and, in the same step, every credential inside it. The secret values are purged, and the records stay available for auditing.

Choose **delete** when nothing should remain. Deleting a vault or a credential is a hard delete: the record is not retained. If an audit trail matters to you, deletion is the wrong tool and archiving is the right one.

| Question | Archive | Delete |
| --- | --- | --- |
| Does the record survive? | Yes | No |
| Suitable for an audit trail? | Yes | No |

Before archiving a vault, consider its sessions. A session that is already running continues. Any session you try to create afterward with a reference to that vault fails, so remove the vault ID from the code path that starts new sessions for that user.

An archived vault can look as though it had been deleted, because list calls for vaults and credentials leave archived records out by default. Add `include_archived=true` to the list request to see them again. Results are paginated, with the newest records first.